# Maintenance plan for two aging computer use agents

An operations group runs two agents on beta versions of Claude's computer use tool, which controls a desktop through screenshots, mouse and keyboard.

**Agent A: `computer_20250124`, configured for Claude Sonnet 4.5 on an Anthropic-operated platform.**
That model is retired there. This tool version is meant for five models: Claude Sonnet 4.5, Claude Haiku 4.5, Claude Opus 4.1, Claude Sonnet 4 and Claude Opus 4. Only Claude Haiku 4.5 is not retired on Anthropic-operated platforms. The group can keep the tool version with that model, or migrate to `computer_toolset_20260801` on a model that accepts it.

**Agent B: `computer_20251124` on Claude Opus 4.5.**
Claude Opus 4.5 is deprecated on Anthropic-operated platforms. The group looks up the retirement date and recommended replacement in the deprecation history on the Model deprecations page. Those dates don't bind partner-operated platforms, which set separate schedules.

**If Agent B is called through Amazon Bedrock's InvokeModel API.**
With `bedrock-runtime`, the beta value leaves the headers and joins the request body. The relevant fragment is:

```json
{ "anthropic_beta": ["computer-use-2025-11-24"] }
```

**Cost baseline while both stay on earlier versions.**
Each of these two versions adds 466–499 tokens to the system prompt and about 735 input tokens for each tool definition, a figure measured with `computer_20250124`. With one definition, that comes to roughly 1,201–1,234 tokens of fixed overhead. The numbers don't carry over to `computer_toolset_20260801`, so an agent that migrates needs a new baseline: about 4,500 input tokens with default members.